The question about end users in the Claude Console acts as a fork for a Claude Platform application that has no approved user profile for Enterprise Frontier Safeguards (EFS). The Console might ask it when a workspace is created with EFS on, or when EFS is turned on for a workspace. If it asked, a No answer with EFS selected creates or selects the whole-application profile. If it didn't, create an `application` user profile and request EFS approval for it.